**Before I write a dispatcher: is there already something that keeps web calls away from my desktop driver when Claude has both toolsets?**

You don't need one if you use the tool runner, the helper in the Python and TypeScript SDKs that runs the agentic loop. Every call from the browser and computer toolsets (both in beta) arrives with a `toolset_name` field whose value is either `browser` or `computer`. The runner reads that field and hands the call to the matching instance. All you do is put both instances in the same `tools` list, for example `tools=[browser, desktop]` in Python. A call marked `browser` reaches your browser instance, and one marked `computer` reaches your desktop instance.